**Q: I'm new to this project. If the container logs never show up in CloudWatch, how am I supposed to see what the coding agent is doing?**

Read the comments on the GitHub issue. In Anthropic's archived demo anthropics/riv2025-long-horizon-coding-agent-demo, an agent that builds full-stack applications from GitHub issues using AWS Bedrock AgentCore and the Claude Agent SDK, the container posts issue comments through direct API calls. LEARNINGS.md names those comments as "the most reliable observability channel until logs are fixed." It offers them as a workaround for the problem in which Python `logger.info()` output from the container may fail to reach CloudWatch and the `otel-rt-logs` stream stays empty.